To let the other side of a Model Context Protocol (MCP) connection know which optional extensions it supports, each party declares them among its capabilities. For a server the declaration goes in `ServerCapabilities`; for a client it goes in `ClientCapabilities`. A third location, the Server Card, was also listed but was unfinished work at the time. This negotiation design comes from SEP-2133, created 2025-01-21, which has Final status and is kept as a record of the design as accepted.